The status codes 404 and 401 mark two separate authentication failures in the Claude Compliance API. A 404 with the message `Not found` generally answers a request that has no key or a key of the wrong type. A 401 Unauthorized answers a Compliance Access Key or Console Admin API key that fails to authenticate, on every endpoint. Two endpoints also use 401 `authentication_error` for a missing or wrong-type key:

```text
GET /v1/compliance/organizations/{organization_id}/settings
GET /v1/compliance/organizations/{organization_id}/security_posture
```